A flight-search tool for the Claude Messages API might accept a destination that must always be supplied, plus an airline that is not mandatory. Both parameters get their own `type` and `description`, while only the mandatory one is named in the final array:

```json
"input_schema": {
  "type": "object",
  "properties": {
    "destination": {"type": "string", "description": "Arrival city"},
    "airline": {"type": "string", "description": "Preferred carrier"}
  },
  "required": ["destination"]
}
```

Within the object-typed `input_schema`, the parameters sit under `properties`, and the list of mandatory names is `required`.